# Code review: changes to a copied `PostgresSessionStore`

The pull request edits a project's copy of `PostgresSessionStore`, the Postgres reference implementation of the `SessionStore` protocol in the Claude Agent SDK for Python. The adapter persists session transcript entries, one per row. It is reference code, not packaged or maintained as production code.

**Change 1: the column type**

```diff
-  entry       jsonb  NOT NULL,
+  entry       text   NOT NULL,
```

The author explains that `load()` has to return exactly the bytes that were stored.

*Reviewer:* The SDK doesn't ask for that. Under the `SessionStore` contract, `load()` must return entries that are deep-equal to the stored ones, with matching keys and values, and need not be byte-equal. Key reordering by `jsonb` is explicitly allowed, and the SDK never byte-compares stored entries. Please revert unless our own code needs byte-stable storage. If it does, `text` is a valid choice, and so is `json`, which preserves the text as-is.

**Change 2: a manual cleanup note after the adapter tests**

The author added a reminder to drop leftover tables by hand after running these commands from the SDK repository:

```bash
docker run -d -p 5432:5432 -e POSTGRES_PASSWORD=postgres postgres:16-alpine

SESSION_STORE_POSTGRES_URL=postgresql://postgres:postgres@localhost:5432/postgres \
    pytest tests/test_example_postgres_session_store.py -v
```

*Reviewer:* The two commands are right: the first starts a local server and the second points the tests at it. The reminder can go. Each run of `tests/test_example_postgres_session_store.py` works in a newly created, random-suffixed table and `DROP`s that table on teardown, so the target database ends up clean.